The setup deadline for end-customer zero data retention (ZDR) is tied to the offer itself. A company finishes the setup steps before it offers ZDR to one of its customers (an end customer) on Claude models that require data retention, which are the models where ZDR is offered to eligible end customers. One exception exists: if Anthropic has given the company a later date for a specific model, the steps for that model are due by that date instead. Even then, the terms might need to be accepted before that date.